Adding Riskified's beacon fraud detection to a merchant storefront is an integration task that one Claude marketplace plugin says it automates. A developer working in Claude Code on such a storefront would look for a set of Riskified developer tools packaged for that environment. The plugin that offers them is named Riskified Beacon Integration, and the automation claim comes from its marketplace listing.